**Light button text equals dark button background**

Comparing the two variants of the Claude button shows one value moving between roles. The color of the label on the light variant is also the fill of the dark variant. In CSS terms, `--claude-button-text` in `.claude-button` and `--claude-button-fill` in `.claude-button-dark` hold an identical hex code. This applies to sign-in and Linked billing buttons alike in the Claude Platform OAuth beta, since they have one design. The shared code is `#141413`.